**Questions and answers: what the Claude directory submission portal tells a developer**

*What is the portal for?*
Anthropic announced the directory submission portal on September 25, 2026 as a new developer portal with three jobs: accepting plugin submissions for the Claude directory, tracking them through review, and showing usage analytics once they are live. A plugin is a package of MCP connectors, Agent Skills, or both that extends Claude.

*What can I see while my plugin is under review?*
The portal reports review status and feedback. You can see where the plugin is in the review process, read the results from the safety scan, and view recommended changes.

*What separates the review stage from the live stage?*
Approval comes first, followed by your own decision. Once the plugin is approved, you choose when to publish it in Claude.

*Which usage figures appear after launch?*
Usage analytics show installs, divided by product surface and by version. Anthropic's stated purpose for these figures is to help developers prioritize fixes and features for their users.

*Can I learn how people find my plugin?*
Yes. On the discovery side, you see how often your listing is viewed and which searches lead people to it.

*How do the two kinds of analytics differ in use?*
Install data guides work on the plugin itself, such as which fix or feature comes next. View and search data guides work on the listing, which you can refine to reach new users.